Messages API code that received thinking text on Claude Sonnet 4.6, Sonnet 4.5, Sonnet 4 or Haiku 4.5 without choosing a display mode finds empty `thinking` blocks after moving to Claude Sonnet 5.6. Those earlier models returned summaries by default, and the newer one has to be asked. To get reasoning summaries plus the progress updates that Claude Sonnet 5.6 writes between tool calls, set `display` in the thinking configuration to `"summarized"`.